**Moderating posts in many languages without per-language models**

A platform serving a global audience receives user content in multiple languages. Covering them with human reviewers means recruiting staff fluent in every supported language. Covering them with traditional ML usually means maintaining one model per language or translating extensively. A team that wants to avoid both burdens can use Claude, whose multilingual ability allows it to classify content across various languages with neither dedicated models nor heavy translation.